Uploading a file with `POST /v1/files` produces an entry in the Claude API's compliance activity feed, listed by `GET /v1/compliance/activities`. The entry names the new file by its tagged ID in `file_id`. It may also carry a tagged session ID in `session_id`, but that field is for agent-api only and can be missing or null, so code reading the feed cannot count on it. The entry's type is `platform_file_uploaded`, and its object name is `PlatformFileUploaded`.